To fetch Zoom Phone voicemails, an app can call Get user's voicemails, Get voicemail details, Get user voicemail details from a call log or Download a phone voicemail. For recordings, the matching calls are Get user's recordings, Download a phone recording and Download a phone recording transcript. In the Classic OAuth Scopes reference of the partner-built Zoom plugin (anthropics/knowledge-work-plugins on GitHub), these seven APIs are associated with the OAuth permission `phone:read`, described as "View your phone information".